**Voice > Language setting for Claude voice mode**

The Voice > Language setting chooses the language for Claude voice mode, the beta feature for spoken conversations with Claude. It is found under Settings > General. Changing the app's display language does not change the voice language, so the voice language has to be set here. A user can also ask Claude to switch languages during a voice conversation. Support for languages other than English is in beta.